**My sanity check says per-project messages can't exceed a user's chat total. Valid?**

*It compares List User Activity with and without `project_id`, and I'd like to know whether to trust it.*

That rule can fail on correct data. The Claude Enterprise Analytics API project fix scheduled for November 24, 2026, also changed List User Activity when filtered by `project_id`. With the filter, `message_count` and `distinct_conversation_count` can be higher, `last_activity_date` can be later, and more users can appear.

Without the filter, some of those same messages count in `chat_cowork_unified_metrics.sessions.message_count`. A user's chat `message_count` can therefore be higher filtered than unfiltered. The fix applied to data for November 20, 2026 (UTC) and later, and earlier days were not recounted.